**Which CLAUDE.md does Claude Code actually use if I have several? Just the closest one?**

It doesn't pick a single one. `CLAUDE.md` is the markdown file of instructions that Claude Code reads automatically, and Claude looks for it in a few places and merges what it finds, going from broad to specific:

1. `~/.claude/CLAUDE.md` covers every project on your machine.
2. `<repo-root>/CLAUDE.md` covers the current project and is the main one.
3. `<subdir>/CLAUDE.md` covers that subdirectory. It is loaded on demand when Claude reads files there, not at session start.

Your personal preferences, the project's conventions and any module-specific rules can therefore each live in their own file.